**Q: I'm the accountant receiving a 1099 prep package that a client made with Anthropic's Small Business plugin. What is left for me to do?**

A: The package, produced by the plugin's tax-season-organizer skill, closes with a next steps checklist addressed to you. It has six action items:

- collect missing W-9s
- confirm unknowns
- review near-threshold payees
- verify corporation exemptions
- confirm 1099-K overlap handling
- file by January 31

Near-threshold payees are those paid USD 400 to USD 599. The 1099-K overlap concerns contractors paid through PayPal or Stripe, which, according to the skill, issue their own 1099-K forms. "Unknown" is one of the three W-9 statuses in the candidates table, alongside on file and missing.